# How to Load an Acquired Company's Contracts with the integration-management Skill

The integration-management skill, part of the corporate-legal plugin in Anthropic's claude-for-legal repository, tracks the legal work that follows the closing of an M&A deal. Its Contract Assignment mode (Mode 2) imports the acquired company's contracts so that they can be classified.

**1. Run the mode.**

```
/corporate-legal:integration-management --contracts [--deal [code]]
```

This command stands apart from the main `--init` step. You can run it independently, and you can run it again whenever the contract list changes.

**2. Point to a connected repository if you have one.** Google Drive, Box, SharePoint, or a VDR (virtual data room) that is still accessible after close all qualify. Give the folder path or folder name. The skill tells Claude to record each document's filename and path, then read it for the counterparty, the contract type, the assignment clause text, any change of control clause text that is present, and the annual value if one is stated.

**3. Alternatively, upload a list.** The upload can be the Material Contracts schedule from the purchase agreement's disclosure schedules, a CSV or Excel export from a contract management system, or a list prepared by hand. Two columns are mandatory: Contract Name and Counterparty. Contract Type, Annual Value and Assignment Clause text are helpful but optional. A contract that arrives without assignment clause text has its `assignment_mechanism` set to "not_reviewed" and is flagged for follow-up.

**4. Fall back on the purchase agreement.** When you have neither a repository nor a list, the skill has Claude read the Material Contracts schedule from the disclosure schedules of the purchase agreement that was uploaded during `--init`. This route yields only parties and contract types, so the assignment clauses will need manual review.